# Worked Example: Two Failures While Building a Chat Card

This example applies the error-codes reference from the team-chat skill of the Zoom plugin. The plugin is partner-built, lives in the anthropics/knowledge-work-plugins GitHub repository, and helps Claude users plan, build and debug Zoom integrations. Its reference files common failures under auth errors, webhook errors and message rendering issues, and the developer in this example meets the first and the third.

**First failure.** A developer has a bot that posts a message card, a structured message built from components and described in a JSON payload. She adds a call to a user API, and it returns:

```
Invalid access token
```

The reference offers three common explanations for that text, so she checks each. The token has not expired and has not been revoked. It is not missing scopes, the permissions that a token carries. That leaves the token type, and she finds that her code sent the bot token to the user API. The reference notes that the mismatch can also run the other way, with a user token used where a bot token is expected. She switches to the right type of token and the call succeeds.

**Second failure.** Her updated card does not render. This symptom belongs to the message rendering group, where the reference lists two common causes: an invalid JSON payload and unsupported component types. She first confirms that the payload is valid JSON. It is, so she turns to the components and finds one whose type is unsupported. After she removes it, the card appears.

Each failure was matched to its group by symptom, and the group supplied a short list: three candidates for the token error and two for the card.